**When /demand-intake asks its strategic block**

The `/demand-intake` skill, part of the litigation-legal plugin in Anthropic's claude-for-legal repository, gathers context before a demand letter is drafted. It always asks eight core questions and adds a strategic block when any one of four conditions holds: the demand type is `cease-desist`, `breach-cure`, `employment-separation` or `preservation`; the dollar value of the desired outcome is at or above the medium-severity band in the risk calibration of the plugin's practice `CLAUDE.md` configuration file; that file's landscape lists the counterparty as a customer, competitor or frequent adversary; or the user ran the skill with `--full`.